**What a Claude Tag channel rule covers**

A Claude Tag channel rule attaches a bundle to Slack channels by name pattern, and its scope sets its reach. A rule for all workspaces, or one on the **Slack** page, covers matching channels in every connected workspace. A rule on one workspace covers that workspace's matching channels alone. Within the scope, the bundle is granted in each matching channel Claude is in, even those it was invited to before the rule existed. Channels matching a blocked pattern stay off-limits regardless, except in some Enterprise Grid setups.